A team that leaves the Claude API beta `mid-conversation-system-clear-at-2026-08-21` off has no turn-scoped system messages (system entries that the API clears at the next user message), but it can still ask Claude Fable 5.1 to group independent tool calls. The reminder, "First privately list what you need next; then request every item that doesn't depend on another's result in this one response.", moves into the same user message as the tool results. There it takes the form of a text block positioned after the `tool_result` blocks.